`web_search_tool_result` is the content block that holds what the Claude API's web search tool found. In a Messages API response where Claude searches directly, it follows a `server_tool_use` block and repeats that block's `id` in `tool_use_id`. Its `content` is a list of `web_search_result` items. A short `text` block announcing the search may come before this pair, and the answer comes after it in `text` blocks, where sourced statements carry a `citations` array.

```json
{
  "type": "server_tool_use",
  "id": "srvtoolu_01WYG3ziw53XMcoyKL4XcZmE",
  "name": "web_search",
  "input": {"query": "claude shannon birth date"}
},
{
  "type": "web_search_tool_result",
  "tool_use_id": "srvtoolu_01WYG3ziw53XMcoyKL4XcZmE",
  "content": [
    {
      "type": "web_search_result",
      "url": "https://en.wikipedia.org/wiki/Claude_Shannon",
      "title": "Claude Shannon - Wikipedia",
      "encrypted_content": "EqgfCioIARgBIiQ3YTAw...",
      "page_age": "April 30, 2025"
    }
  ]
}
```